# Troubleshooting: my MCP SDK warns that a feature is deprecated

**Symptom.** A Model Context Protocol (MCP) client or server produces a Python `DeprecationWarning`, a Node.js warning from `process.emitWarning`, or a log message about a deprecated MCP feature.

**Cause.** Tier 1 MCP SDKs should emit a runtime warning whenever a deprecated feature is exercised, through whatever mechanism is idiomatic in the language. A Tier 1 SDK that consistently fails to surface a Deprecated feature faces tier relegation.

**Diagnosis.** Look the feature up in the Deprecated registry at `docs/specification/draft/deprecated.mdx`, the one list of all features in a Deprecated or Removed state. A deprecated feature's entry gives its deprecation SEP (Specification Enhancement Proposal), the revision in which it became Deprecated, its migration path, and its earliest removal.

**If the feature is Deprecated.** It is still part of the specification, with removal scheduled. Code that already uses it should follow the documented migration path before the earliest removal date. A new implementation should not adopt it in the first place.

**If the feature is Removed.** It is gone from `draft` and will be missing from the next Current revision of the specification. An implementation that targets that revision must not depend on it. To understand the old behavior while migrating, consult the Final revision in which the feature last appeared, where it stays documented.

**If the SDK still exposes a Removed feature.** This alone is not a defect. The specification's removal of a feature puts no obligation on an SDK to drop it from releases, and the SDK's revision-support policy decides when that happens. Presence in the SDK therefore does not show that the feature exists in the revision you target.